An administrator unsure where to find product analytics should first ask which Claude product the organization manages. If the answer is the Claude Platform, the match is the Claude Code Analytics API. If it is Claude Enterprise, the match is the Claude Enterprise Analytics API. When the answer is "both," the organization can provision both keys, using each API for the data that belongs to it. Their shared place under the Admin API reference does not make them a single API.